**I assumed Tropic gives Claude a single price-check tool and nothing else for benchmarking. Did I get that wrong?**

There are four, going by the tool names in Tropic's Claude marketplace listing. Those named for price benchmarking are `run_price_benchmark`, `list_price_benchmarks`, `get_price_benchmark` and `create_manual_benchmark_request`. Their names point to running a benchmark, listing benchmarks, getting one benchmark and creating a manual benchmark request. These four are part of the 14 tools that Tropic lists. They line up with Tropic's claim that connecting it to Claude lets you benchmark software and AI pricing against $18B+ in verified technology transactions.